`client.beta.organization.rbac_groups.members.list` is the Python SDK method for reading a Claude Enterprise group's membership. It calls `GET /v1/organizations/rbac_groups/{rbac_group_id}/members` in the Admin API, and the results are ordered oldest first. Every entry has `type: "rbac_group_member"` plus `rbac_group_id`, `user_id`, `email` and `created_at`. The required scope is `read:rbac_groups`; a key with the read-only `read:org_audit` scope is also accepted.

```python
import anthropic

client = anthropic.Anthropic()

members = client.beta.organization.rbac_groups.members.list(
    "rbac_group_01UvWxYzAbCdEfGhIjKlMn", limit=100
)

for member in members:
    print(f"{member.user_id}: {member.email}")
```